"It passed the signature check, so it's the current version, right?" asks a developer at a dental-supply distributor. She is connecting claude.ai to an order-tracking MCP server and picked her container digests from a registry listing.

A pass doesn't settle that question. For an MCP tunnel in Claude Enterprise, older signed releases also pass the cosign signature check, so digests taken from the registry can verify and still be out of date.

The MCP tunnel releases page is where the values come from. She takes the chart version and three digests from it: one for the Helm chart, one for the `tunnel-gateway` image, and one for the `tunnel-client` image. Every digest begins with `sha256:`. Those values replace `<chart-digest>`, `<gateway-digest>`, and `<client-digest>` in the verification command, and she uses the same version and digests in the later deployment steps.